Admin oversight combined with streamlined management is an outcome that one Claude marketplace listing attributes to permission-based access. The statement follows the listing's account of what finance teams and employees each get from the integration, such as compliance monitoring for finance and policy answers for employees. It belongs to the entry for Brex, the integration tagged "Intelligent finance automation" that links Brex with Claude.